Elena's team built a small tool server for their parts catalog and called it `widgets`. In their Claude Code cloud sessions its tools have vanished. She tried adding an underscore to the name, and the server still did not load.

The name itself is the problem. Claude Code 2.1.285, released September 29, 2026, made the MCP server name `widgets` reserved in cloud sessions and on self-hosted runners. An MCP server is a server that gives Claude tools. A user's own server under that name no longer loads in those environments, and neither does one with a close spelling such as `widgets_`.

The fix is to rename the server. Elena should pick something clearly different, such as `parts-catalog`, rather than a small variation, and use the new name for both cloud sessions and the team's self-hosted runners.